A cinema's seat-booking bot has an error handler that tries to report failures back to Claude. When garbled arguments for the seat tool come through, the handler searches for the call it should reply to and finds nothing.

Nothing exists to be found. In the Claude TypeScript SDK's beta tool runner, `client.beta.messages.toolRunner` with `stream: true`, tool-input JSON that cannot be parsed at all rejects the `for await` loop over the runner. An `is_error` result, which tells Claude that a call failed, has to answer a `tool_use_id`. Here the `tool_use` block never completed, so there is no `tool_use_id`, and that route is closed.

The bot should instead wrap the loop, rethrow `Anthropic.APIError`, and re-issue the turn with a cap on consecutive failures. A consumed runner cannot be iterated again, so the retry builds a new one from the conversation so far:

```typescript
runner = client.beta.messages.toolRunner({ ...runner.params });
```